The prompt that Anthropic provides for Claude's memory import is a piece of text that the user pastes into a chat with another AI provider. Anthropic says it is written specifically to help the user get all of their context in one chat. It works as the first step of the import, and its results are what the user then pastes into Claude's memory settings.